When should a Model Context Protocol (MCP) client start polling a task it has requested? In the experimental tasks design, the recommended moment is after the server signals that the task exists. Starting earlier, with no signal, is reserved as a fallback for constrained environments where notifications cannot be delivered, and it is not the standard path. The signal to wait for is the `notifications/tasks/created` notification, and the guidance comes from SEP-1686, a proposal created on 2025-10-20 and now kept as a historical record.